**Two queues for errored batch requests**

Errors from a Claude Message Batch call for different follow-up. Server errors can be retried directly, while validation failures, reported as `invalid_request_error`, need a corrected request body before they are re-sent. A Python script can sort them into separate lists by reading the nested error type, found in the Anthropic SDK at `result.result.error.error.type`:

```python
import anthropic

client = anthropic.Anthropic()
needs_fix, resend = [], []

for result in client.messages.batches.results("msgbatch_01HkcTjaV5uDC8jWR4ZsDV8d"):
    outcome = result.result
    if outcome.type != "errored":
        continue
    if outcome.error.error.type == "invalid_request_error":
        needs_fix.append(result.custom_id)
    else:
        resend.append(result.custom_id)
```